The memo template of `/ip-clause-review`, a skill in Anthropic's claude-for-legal repository, opens with the work-product header, a title and three fields:

```markdown
[WORK-PRODUCT HEADER — per plugin config ## Outputs]

# IP Clause Review: [Counterparty] [Agreement Type]

**Reviewed:** [date]
**Our side for IP:** [Granting / Receiving / Both]
**Governing law:** [jurisdiction]
```

Six headed parts follow: a two-sentence bottom line with issue counts by severity and the named approver, the assignment gap check, clauses grouped Critical to Low, cross-clause consistency, the jurisdiction note and approval routing.